The Zoom plugin's iOS Meeting SDK versioning reference keeps a list of contradiction and drift notes, and one concerns where the documentation lives. It observes that the `README.md` in the Zoom iOS Meeting SDK package points to the generic Meeting SDK docs root. The platform docs for iOS are located elsewhere, at `/meeting-sdk/ios/`. The Zoom plugin is a partner-built Claude plugin in Anthropic's knowledge-work-plugins repository.